**PHP dev here. Examples say `inference_data_privacy`, but is that how it's spelled in my SDK?**

In PHP it's `inferenceDataPrivacy`, and Java spells it the same way. C# and Go capitalize the first letter: `InferenceDataPrivacy`. The form `inference_data_privacy` is what the Python SDK uses.

All of these name one workspace setting for Enterprise Frontier Safeguards (EFS, in beta) in the Admin API. It holds the values that attach your customer-owned Cloud Storage bucket to a workspace: where Sealed Safety Data goes, whether Anthropic Human Review is disabled, and optionally where Transcripts and Safety Cases go. You can send it in a Create Workspace request to get a workspace with the bucket already attached.